Roughly 14 minutes and $0.68, with another $0.40 for Claude Code's own classifier, is what a trial review took in the test setup of the authors of the claude-quickstarts pull request review crew. The trial target is a copy of the sample shop `tinyshop/` and a pull request that adds a button to quote postage, with a bug that slips past the change's own tests. The output is the comment the crew would post, printed rather than posted. The command for this demo is:

```bash
python demo.py
```